**New to this. Once I've added the Tomorrow.io Weather MCP App to Claude, do I need to learn commands or pick a widget from a menu?**

You don't need to, going by the app's Claude marketplace listing. You ask an ordinary question, and Claude renders the right widget automatically. The listing gives three sample prompts: "What's the weather in Tokyo?", "Compare air quality in LA and Beijing", and "Is there wildfire risk near me?". Between them, those examples cover a single city's weather, an air quality comparison between two places, and a wildfire question. In each case the user names the subject in plain language and, per the listing, the choice of widget in the Tomorrow.io Weather MCP App is left to Claude.